**Completion, failure and expiry share one final event**

A workflow that finishes, one that fails and one whose lifetime runs out all close the same way. So do a stop by the agent and an archive of the session. For a running workflow run in the Claude Managed Agents beta (one execution of an agent-written program that runs many agents), a single handler can therefore catch each ending and read `result` to learn how the run ended. That handler listens for the run's last `workflow_run.*` event, `workflow_run.status_ended`.